**Q: I've been tracking my job search in numbers for a few months and I'd love a visual of it for a talk I'm giving. A friend said Pagespool's Sankey Diagram Maker plugin for Claude only handles money, like budgets. Is that right?**

No, it isn't limited to money. Pagespool's listing in the Claude marketplace names three examples of numbers you can give Claude with the Sankey Diagram Maker plugin: those of a budget, a job search or your energy use. What you get back is a Sankey diagram, which shows where something comes from and where it goes using bands as wide as their amounts. The listing says the diagram is for printing or for putting in a presentation, which covers your talk.